A dashboard for a call-center coaching tool paints a request green whenever the Claude API's cache diagnostics come back empty. The developer treats any null as proof of a prompt cache hit, but the bill does not match all that green.

Cache diagnostics is the opt-in, server-side comparison of a request with the previous one, on platforms that have it. It has two null-shaped results with different meanings, and neither confirms a hit.

`diagnostics: null` means nothing diverged before the last cache breakpoint. The requests matched, which is a separate matter from the cache being read.

`{"cache_miss_reason": null}` means the comparison was not ready yet. The right move is to look again on the next turn.

To know whether tokens were actually served from cache, the dashboard should read `usage.cache_read_input_tokens`.